On Monday, Tobias asked Claude in a regular chat to put a budget spreadsheet into his connected storage app, and it worked. On Tuesday he tried to have a scheduled task do the same, and no file arrived.

The difference is where he asked. File transfers with connectors, the beta feature that lets Claude send files to connected apps and save files from them, don't work in scheduled tasks. They also don't work in incognito chats or in Claude Code sessions started with Remote Control.

They do work in chats in the new Claude experience on the web, Claude Desktop, Claude for iOS, and Claude for Android. They also work in Claude Code in the terminal, in VS Code, and on the web. Tobias should make the request from one of those places, for example an ordinary chat in Claude Desktop.